**Why allowing a host in Claude Tag can stop some requests**

Just three HTTP methods, `GET`, `HEAD` and `OPTIONS`, are covered by default when a Claude Tag Bundle allows a named host. Any other method that was permitted solely by the environment is stopped once that allowance exists. Blocks have their own caveat: a Bundle whose attachment sits closer to the Slack channel is able to override one. Both behaviors belong to Bundle Domains, which the beta organization API adds through Create Bundle Domain:

```
POST /v1/organizations/claude_tag/bundles/{bundle_id}/domains
```